**Only total request volume is known for this Claude API workload. Back-of-envelope prompt-cache hit rate?**

Model the requests as Poisson arrivals: hit rate ~ `1 - e^(-lambda·TTL)`. Here lambda is requests per second and TTL is the cache entry's lifetime, in seconds so the units cancel.

```python
import math

def poisson_hit_rate(requests_per_second, ttl_seconds):
    return 1 - math.exp(-requests_per_second * ttl_seconds)
```

Convert your daily or monthly volume to a per-second rate first. As a reference point, lambda·TTL = 1 gives about 63%. This approximation is meant for the case where aggregate volume is all you have. If request timestamps are logged, simulate hits from the actual gaps between requests, and if `response.usage` is logged, measure the hit rate.